# Design note: distributing plugins without git in Claude Desktop 3P deployments

**Problem.** An administrator of a third-party (3P) Claude Desktop deployment wants members to receive approved plugins, but the devices have no git.

**Chosen mechanism.** The setting `allowedPluginMarketplaces`, which was in beta, lists admin-configured plugin marketplaces. Claude Desktop v1.32352.0 (2026-08-17) gave it a `url` source: the organization hosts a `marketplace.json`, and plugins arrive as zip archives over HTTPS. No git is needed on the device.

**Pinning.** Setting `manifestSha256` pins the exact manifest. The pin is required for automatically installed plugins, so a design that installs plugins for members must include it.

**Authentication.** The same release added `inferenceCredential` as a `credentialKind`. When the `url` marketplace is hosted on the organization's inference gateway, the app fetches it with the credential that it already uses for inference. Hosting the marketplace there therefore lets the design reuse that credential.

**Scope.** Version 1.32352.0 also widened where admin-configured marketplaces apply. They took effect in Code sessions as well as Cowork, and this included automatically installed and required plugins. Review the plugin list with both kinds of session in mind.

**Withdrawal.** Removing a plugin marketplace from the configuration already removed its plugins from members' devices. Version 1.32885.1 (2026-08-18) brought the other delivery route, the organization plugins endpoint, into line: once that endpoint is removed from the configuration, the plugins it had installed are removed from members' devices too. An organization that migrates from the endpoint to a `url` marketplace should plan for those plugins to disappear when the endpoint entry is deleted.